Listing `203.0.113.0/24` admits IPv4 addresses in that range and no IPv6 addresses; IPv6 takes a separate entry such as `2001:db8::/48`. This distinction affects the automation that maintains a Claude organization's IP allowlist. Once the allowlist is on, the address that the automation sends from has to be on the list, in whichever family it uses, before it can read or replace the list through the beta IP allowlist endpoints of the Admin API.